Memory versions are the history layer of Claude Managed Agents memory stores, which are in public beta under the `agent-memory-2026-07-22` header. A store holds memories, small text files that outlast a single session. Each time one of them is mutated, the platform records a snapshot whose ID starts with `memver_`. Snapshots are immutable, and they keep accumulating for as long as the parent memory lives. Their purpose is audit, meaning a record of what changed, and rollback to an earlier point in time.